**Can I drop the empty struct from `Cancel`?**

*While tidying our Go code I found `anthropic.MessageBatchCancelParams{}` passed with nothing inside. It looks like leftover noise. Safe to delete?*

Keep it, because it is a required argument. In the Claude Go SDK, `client.Messages.Batches.Cancel` expects three things in order: a context, the ID of the message batch, and an `anthropic.MessageBatchCancelParams` struct. With no fields to set, you pass the empty literal:

```go
canceled, err := client.Messages.Batches.Cancel(ctx, batchID, anthropic.MessageBatchCancelParams{})
```

The same convention shows up on neighboring methods, which take a params struct after the batch ID even when it's empty. Fetching a batch, for example, is `Get(ctx, id, anthropic.MessageBatchGetParams{})`.